Owen pastes the same release checklist prompt into Claude Code every Friday and wishes he could trigger it with a slash name, like the commands that ship with the tool.

He can do so by writing a skill, which is how users add their own commands to Claude Code. A skill is a prompt handed to Claude, so his checklist suits the format.

The commands included in Claude Code come in three kinds. Most are built-in commands, whose behavior is coded into the CLI. Some are bundled skills, which work like the skills that users write themselves. Others are bundled dynamic workflows, which fan work out across many subagents and run in the background. Owen's checklist would work the same way as the bundled skills do.